**Q: Just checking my understanding: in Claude's beta Messages API, opening another browser tab gives you a blank one plus an identifier for it. Correct?**

Correct. The `new_tab` tool in the `browser` toolset opens a new empty tab and returns that tab's tab_id. Its input type is `BetaBrowserNewTabInput`, and a call is a `BetaBrowserNewTabToolUseBlock` with `name: "new_tab"` and `toolset_name: "browser"`. The tab starts empty, and going to a URL is the job of a different tool, `navigate`. Other browser tools use `tab_id` to single out a tab: `read_console` takes it as an optional field, and `close_tab` takes it to name the tab to close.